A Team organization may find that one of the settings behind Claude's Projects feature (public beta) is already on, because on a Team plan it can be enabled by default; turning it off is possible. The setting lives at **Organization settings > Projects** and shares its name with the role Claude plays in a project, where it starts threads for the tasks you send: **Project coordinator**.